An ID such as `acme-claude-sonnet-4` embeds a Claude model name together with its version, and Claude Code takes the model from that text when the ID is the `name` of an `inferenceModels` entry in Claude Desktop on 3P. An ID like this that serves some other model should be renamed to drop the version. Otherwise, the embedded model is the one to enter in `behavesAs`, the attribute that declares the underlying Claude model, which Claude Code disregards in this case.